**`ccr_agent_proxy_profile_unbound` is not a complete list of detachments**

`ccr_agent_proxy_profile_unbound` is recorded in the Activity Feed when a Claude Tag Bundle is detached, but it does not cover every case. Removing a Slack channel detaches its Bundles too, and no event is written for each of them. Treat `ccr_agent_deleted`, the removal event, as detaching all of that channel's Bundles. The Claude Tag API is in beta and limited to Claude Enterprise organizations.